**The app-or-chat rule for MCP Apps**

The rule for splitting interactions between an MCP App and Claude's chat has two halves. An interaction goes through chat if it requires language understanding or generates a response from Claude. It is handled in the app if it is a direct UI action on content the app already controls. Sorting data that the app displays falls on the app side, while a request to redo something falls on the chat side. MCP Apps are interactive interfaces that appear within Claude's conversational flow.